Once the Oak National Academy connector is connected, Claude can draw on thousands of sequenced curricula and teaching resources from Oak. The material spans 17 subjects and Key Stages 1 to 4, the phases of England's national curriculum that Oak covers. The connector's marketplace listing adds a caution: "Claude can draw on Oak's content, but will not always do this."